**Q: I assumed that skills are just files, so using them in Claude Managed Agents would fall under zero data retention. Is that right?**

No. Skills in Claude Managed Agents (beta) are not eligible for zero data retention (ZDR). There is one exception: self-hosted Managed Agents under Legacy ZDR.

Skills are indeed filesystem-based resources, but the agent uses them within a session, and sessions in Claude Managed Agents are stateful resources. A session's transcript persists until you delete it. Removing a transcript is therefore an action that you take, and it stays stored until then.